On Monday morning a high-school teacher named Gabriel found that the gradebook helper he had built for Claude Desktop no longer responded. His first impulse was to delete everything and reinstall.

The helper is a Model Context Protocol (MCP) server, and an MCP issue has four first steps that come before anything drastic. Gabriel checks the server logs. He tests the server with the MCP Inspector, an interactive testing UI that connects to stdio or Streamable HTTP servers and can exercise his server standalone, apart from Claude Desktop. He reviews the configuration, which for him is `claude_desktop_config.json`, where invalid JSON syntax, missing required fields, and type mismatches are common startup problems. Finally he verifies the environment. That step matters because servers launched over stdio inherit only a limited, platform-dependent subset of environment variables, so a value that his helper needs may have to be supplied through the `env` key.